# Reference card: the removal phase of an MCP tunnel certificate option change

Use this card once a Claude Enterprise MCP tunnel has a second install running with the new certificate option beside the first.

**Entry condition.** The second install has passed the tool call test on the setup page. Nothing below starts without that result: moving hosts, removing the first install and adding hosts back all wait for it.

| Order | Action | Name and directory, or first host |
|---|---|---|
| 1 | Remove each added Docker Compose host and add it again from the second install | The host's own name and directory |
| 2 | Remove the first install, unless it was removed early | The first install's own name and directory |
| 3 | Add back hosts that were removed while adding the second install | Second install as first host |
| 4 | Optional, Helm only: raise `gateway.replicaCount` and apply the change | The second install's name |

**Row 1.** Added hosts keep using the first install's certificate authority (CA) until they are moved. The second install becomes their new first host, and the move comes before the first install is removed.

**Row 2.** This removal includes a task for an Owner (Owner or Primary Owner): revoking the first install's CA. The Owner skips the revocation if anything else still uses that CA.

**Row 4.** The target is the value that the first install had.

**Keeping names apart.** The second install was given another install name and a new directory so that the first install's files weren't overwritten. Its steps and commands use the new name, while row 2 uses the old one.